A postdoc in plant biology has picked up AI habits from hallway tips and scattered posts, and she wants something organized that she can finish between experiments. AI Fluency for Scientists on Claude Academy fits that goal. It is a structured program that teaches scientists how to approach their work in an AI-fluent way, so she follows a planned sequence instead of collecting tricks. The course has 40 lessons and takes about 3 hours in total, which she can spread over a few afternoons. Two conditions are worth knowing before she starts. The course is in beta, and it gives no completion badge, so she will have no badge to show her department after finishing lesson 40.